An automation agent copies shipping orders into an old freight program by clicking and typing on screen. It worked on Claude Fable 5, and on Claude Fable 5.2 through the Claude API every request now comes back as a 400 error.

The rejected piece is the computer use tool. Claude Fable 5 accepts a `tools` entry of type `computer_20251124` with its beta header. Claude Fable 5.2 rejects that entry on every platform but one, Amazon Bedrock.

The developer should declare the computer use toolset, `computer_toolset_20260801`, in place of `computer_20251124`. Swapping the type is only part of the work: the agent loop also has to be updated for the toolset. Claude Mythos 5.2 follows the same rule, including the Amazon Bedrock exception.